A marketing agency's Python caption generator is moving off a legacy workspace key, a Claude Platform key that acts as no one. The developer holds a new service account key scoped to the organization and needs to put it into service.

Replace the old key wherever the integration reads it, usually the `ANTHROPIC_API_KEY` environment variable or a secrets manager entry. Because this key is scoped to the organization, each Claude API request must also send the `anthropic-workspace-id` header. Without it, the API returns a 400 `invalid_request_error`.

The Python SDK can set the header once per client:

```python
client = Anthropic(  # reads ANTHROPIC_API_KEY
    default_headers={"anthropic-workspace-id": "wrkspc_01AbCdEfGhJkLmNpQrStUvWx"},
)
```

The workspace ID appears in the **ID** column of the Workspaces page in the Claude Console. A replacement key scoped to one workspace can leave the header out.